**Getting a 404 when I POST an installation setting for a plugin one of our employees owns. The plugin ID is definitely right. Why?**

The ownership is the cause. In the Claude Plugins API for Claude Enterprise organizations, installation settings belong to organization-owned Plugins. A Plugin owned by a member has shares in place of installation settings, so Set Plugin Installation Setting (`POST /v1/organizations/plugins/{plugin_id}/installation_settings/{target}`) answers with 404 for it, even when the `plugin_` ID is valid. Changing the `target` from `organization` to an RBAC Group ID won't help, because the member-owned Plugin has no installation settings to write at all.